Writing a spec for an online tutoring tool, product manager Aisha needs to know what her developers can capture live from a Zoom lesson and what tends to go wrong. The zoom-rtms skill, part of the partner-built Zoom plugin in anthropics/knowledge-work-plugins, lists both for Zoom Realtime Media Streams (RTMS), Zoom's service for delivering live media to a backend.

Five media types can be configured: audio, video, transcript, chat and screen share. A tutor's spoken words, the typed chat and the shared screen each match a type on that list. The skill sends developers to `references/media-types.md` for configuring them.

For the risks part of her spec, Aisha can use the three common issues that the skill names for troubleshooting: connection problems, duplicate webhooks and missing data. Its guide `troubleshooting/common-issues.md` holds the FAQ and solutions.